What does Anthropic get to see when you prove that you administer a cloud account used for Claude? It gets read access, and the scope depends on whether the cloud is AWS, Google Cloud, or Microsoft Azure. The grant doesn't have to be permanent, because you're able to take it away afterward. In the setup for a linked cloud account, this permission is called verification access, and planning for it belongs before you start the link.